Arcjet, a runtime security platform with a plugin in the Claude marketplace, is credited with four functions in its listing. It detects prompt injection, meaning input written to override a model's instructions. It authorizes the tool calls that agents make. It redacts sensitive data, and it blocks bots and abuse. These are the listing's own claims about what Arcjet does.